Follow one plugin through its life in a Claude Enterprise organization and five Plugins API calls appear. It is first uploaded with `POST /v1/organizations/plugins`. It then shows up in the listing from `GET /v1/organizations/plugins`, and `GET /v1/organizations/plugins/{plugin_id}` fetches it individually. When members need an older or newer version, a rollback or promotion goes through `POST /v1/organizations/plugins/{plugin_id}`. At the end, `DELETE /v1/organizations/plugins/{plugin_id}` deletes it. Together these calls form the plugins resource.